**A retired lighting tool comes back after cleanup**

Midway through rehearsals, a theatre production assistant removed its old lighting-cue tool with a `tool_removal` block and added a new one with a `tool_addition` block. It had been retaining its early messages because an async call was running at a `compaction` block, the summary from threshold compaction on Claude's Messages API (beta header `compact-2026-01-12`). After the next summary, the developer deleted everything before it, and both tool changes were reversed.

The deletion was permitted. All messages before a later `compaction` block can be dropped when that block has a summary and no async tool call was running at it. The side effect is that any `tool_addition` or `tool_removal` block among the dropped messages is undone as well.

Scan the messages for those two block types before deleting, so you know which tool changes will no longer be in effect.